**Q: Given a vault ID, how do I tell which of my app's users it belongs to?**

Tag it when you create it. A vault in Claude Managed Agents (beta, header `managed-agents-2026-04-01`) is the collection of credentials tied to one end user. It takes a `display_name` and an optional `metadata` object for mapping back to your own user records. With `client` as your Python SDK client:

```python
vault = client.beta.vaults.create(
    display_name="Alice",
    metadata={"external_user_id": "usr_abc123"},
)
print(vault.id)  # "vlt_01ABC..."
```

The call returns the complete vault record: `type` (`"vault"`), `id`, `display_name`, `metadata`, `created_at`, `updated_at` and `archived_at`, which is `null` on a freshly created vault.